`r.json()` is new on `.with_raw_response` results in the `anthropic` Python SDK 1.x, along with the iterators `r.iter_bytes()`, `r.iter_text()` and `r.iter_lines()`. The 0.x class, `LegacyAPIResponse`, exposed these only one level down, as in `r.http_response.json()` or `r.http_response.iter_bytes()`. That longer path continues to work in 1.x, which makes rewriting it optional. On an async client the direct form is awaited, as `await r.json()`.

```python
r = client.messages.with_raw_response.create(...)  # sync client
data = r.http_response.json()  # 0.x style, still works
data = r.json()                # added in 1.x
```